**Q: Hi! I just started building with Claude and found an Admin API endpoint called Retrieve API Key. Is that where I should go to see my own keys or make a new one?**

The place for that is the API keys page in the Claude Console, where you can view your own API keys and create new ones.

Retrieve API Key, at `GET /v1/organizations/api_keys/{api_key_id}`, serves a different purpose. It is an Admin API endpoint intended for programmatic key management: code supplies a key's ID and gets back information about that one key in the organization. It requires an Admin API key, and it never returns the key's secret value.